Two colleagues settled a question about a vendor in a chat thread, confirmed it by email, and never wrote it up. Weeks later the head of support operations asks whether the weekly privacy policy check would have noticed their decision. It would not have. The `policy-monitor` skill from the privacy-legal plugin in Anthropic's claude-for-legal repository does not read email or Slack for informal decisions. Its sweep, which looks for gaps between the policy and what the team really does, reads only structured outputs saved to the configured folder, such as PIAs, DPA reviews, and triage results. A decision that exists solely in an inbox or a Slack channel is therefore invisible to it. The sweep can take such a decision into account only if it appears in a structured output saved to that folder.